**All baseline runs first, all candidate runs after**

A developer times the baseline of a Claude API app in one block, then times a candidate configuration in another block, and sees a small gain. That comparison does not qualify, because the two configurations have to be interleaved. Each side also needs three full passes, the baseline and the configuration to be kept alike, measured with an unchanged client over an unchanged path. If the data still do not separate them, the report says "can't tell". These requirements are the latency noise rules for an eval hill-climb.